**Q: Can I run bump-plugin-shas on its defaults, or is there an input I should set myself?**

One input deserves an explicit value. In the `bump-plugin-shas` action from anthropics/claude-plugins-community, `claude-cli-version` defaults to `latest`, but the README says to pin it in your workflow. Other defaults include `marketplace-path`, which is `.claude-plugin/marketplace.json`, and `allowed-hosts`, which is `github.com gitlab.com bitbucket.org`. That host list is the same SSRF (server-side request forgery) allowlist that the companion `validate-plugins` action uses. The `npm-registry` input is empty by default and lets you point to an optional internal mirror.